A warehouse supervisor keeps stock counts in Excel but uses its menus rarely. He wants low-stock rows to turn red, the list ordered by supplier, and a pick list in the status column so that staff stop typing "shiped". He can't remember where any of those commands live.

He doesn't need to. Claude for Excel, the add-in available on Pro, Max, Team, and Enterprise plans, performs native Excel operations when asked for them directly. It can sort, filter, edit pivot tables, apply conditional formatting, and create data validation dropdowns.

His three wishes map to three of those operations, so he asks for them plainly: sort the list by supplier, apply conditional formatting to rows with low quantities, and create a data validation dropdown in the status column. Data tables, macros and VBA operations are a different matter: Claude for Excel does not support them.